The `fast-mode-2026-02-01` beta header is required when a Messages API request uses fast mode (`speed: "fast"`) with Claude Opus 5, where the feature is in research preview. That pairing of API and model is the only one listed as needing a fast mode beta header. Claude Fable 5.2, Claude Mythos 5.2, Claude Opus 5.6 and Claude Opus 5.5 use fast mode without it.